When a document is held in the Files API, a Java request to Claude points at it by id instead of supplying base64 data or a URL. The Claude Java SDK still uses an ordinary `DocumentBlockParam` for this case. What changes is the builder call that supplies the document, which is `.fileSource(id)`.

```java
.addUserMessageOfContentBlockParams(List.of(
    ContentBlockParam.ofDocument(DocumentBlockParam.builder().fileSource(id).build()),
    ContentBlockParam.ofText(TextBlockParam.builder().text("Summarize this").build())))
```